**Business context in Text to SQL prompts**

Business context is one of the prompt additions suggested by the Claude Cookbook guide "Text to SQL with Claude" (September 23, 2024). In a Text to SQL system, Claude converts natural-language questions into SQL queries, and information beyond the database schema can help it generate better ones. Business context covers how the data is used in the organization, the common types of analyses performed on it, and important business metrics derived from it.